Oksana rebooted her laptop mid-afternoon. Her Claude Code session had held an hourly log check, a 2pm reminder and a loop whose timing Claude picked itself. At 3pm she wants to know what comes back.

Resuming with `claude --resume` or `claude --continue` restores tasks scheduled with `CronCreate`, the tool behind session-scoped scheduled tasks. Two kinds are excluded: recurring tasks that have expired, and one-shot tasks whose time has passed. Her hourly check returns, while the 2pm reminder doesn't.

The third item is a self-paced loop, a `/loop` without a fixed interval. After resuming, she reruns her earlier `/loop` command to restart it, and the same step works for any other loop she lost.

How she quits matters too. Exiting between turns by choosing `Exit and stop tasks` loses session-scoped tasks.